**Q: MCP webhooks are at-least-once, so my agent is guaranteed to see every event even if I return 200 right on receipt, correct?**

Not quite. In SEP-3415, the MCP Events Extension (created 2026-10-05, Final), at-least-once delivery in webhook mode holds between the server and your endpoint. Whether the event reaches the agent depends on what your endpoint does.

A `2xx` response tells the MCP server that the event was accepted and needn't be retried. Your endpoint therefore SHOULD NOT return `2xx` until it has durably persisted or forwarded the event. If it acknowledges first and then loses the event in a crash, recovery depends on the client's last persisted cursor (its saved resume position), which may predate the lost event. Write to durable storage or forward the event, and then respond.